`default_config` and `configs` are the two settings shown on the agent toolset entry, `agent_toolset_20260401`, in the `tools` array of a Claude Managed Agents (beta) CreateAgent body. `default_config` carries the default permission policy. `configs` lists settings for individual tools by name. The entry below uses the `auto` policy and disables both `web_fetch` and `web_search`.

```json
{
  "type": "agent_toolset_20260401",
  "default_config": { "permission_policy": { "type": "auto" } },
  "configs": [
    { "name": "web_fetch", "enabled": false },
    { "name": "web_search", "enabled": false }
  ]
}
```